A tutor has Claude Code open and an evening session on contest geometry ahead. She has heard that Anthropic offers an add-on for solving and checking competition problems, and she needs the exact line to type. The add-on is the math-olympiad plugin, a competition math solver with adversarial verification, and this command installs it:

```
/plugin install math-olympiad@claude-plugins-official
```

The part before the `@` is the plugin's name, `math-olympiad`. The part after it is `claude-plugins-official`, the marketplace for Claude Code that holds Anthropic's own plugins. Once the plugin is installed, the tutor can use it with a prompt such as "Solve this IMO problem: [statement]".